**`client.beta.messages.create` with an inline tool (Python SDK)**

`client.beta.messages.create` accepts a `betas` list, and passing `inline-tools-2026-09-15` there allows a system message in `messages` to define a tool. The nesting runs from `tool_addition` to `tool` (type `tool_definition`) to `definition`. After that message's position, `claude-opus-5-6` can call the tool with a `tool_use` block, as it would a tool declared in `tools`. Keep a non-deferred tool in `tools` to preserve the cache.

```python
client = anthropic.Anthropic()

response = client.beta.messages.create(
    model="claude-opus-5-6",
    max_tokens=1024,
    betas=["inline-tools-2026-09-15"],
    tools=[{
        "name": "get_weather",
        "description": "Get the current weather for a location.",
        "input_schema": {
            "type": "object",
            "properties": {"location": {"type": "string", "description": "City name"}},
            "required": ["location"],
        },
    }],
    messages=[
        {"role": "user", "content": "How many orders shipped yesterday?"},
        {"role": "system", "content": [{
            "type": "tool_addition",
            "tool": {"type": "tool_definition", "definition": {
                "name": "db_query",
                "description": "Run a read-only SQL query against the analytics database.",
                "input_schema": {
                    "type": "object",
                    "properties": {"sql": {"type": "string"}},
                    "required": ["sql"],
                },
            }},
        }]},
    ],
)
```